**Worked example: taking inventory of Anthropic-managed Skills in Python**

A developer wants to know which pre-built Skills (task packages maintained by Anthropic, such as `xlsx` and `pptx`) are available and what each does. The Claude Cookbook Skills tutorial of October 14, 2025 does this with the beta Skills API in the Anthropic Python SDK. That API requires the skills beta header, so the client is created with it as a default.

```python
client_with_skills_beta = Anthropic(
    api_key=API_KEY, default_headers={"anthropic-beta": "skills-2025-10-02"}
)

skills_response = client_with_skills_beta.beta.skills.list(source="anthropic")

for skill in skills_response.data:
    print(skill.id, skill.display_title, skill.latest_version, skill.created_at)
    version_info = client_with_skills_beta.beta.skills.versions.retrieve(
        skill_id=skill.id, version=skill.latest_version
    )
    print(version_info.name, version_info.description)
```

The list call, filtered with `source="anthropic"`, returns entries in `data`, each exposing `id`, `display_title`, `latest_version` and `created_at`. To read a skill's `name` and `description`, the loop makes a second call, `versions.retrieve`, passing the skill's ID and its latest version.

These results relate to the metadata that every skill has. The `skill_id` uniquely identifies it, for instance "xlsx". The `version` holds either a number or "latest". The `name` is meant for people to read, the `description` explains the skill's purpose, and the `directory` is its folder structure.

Having seen the inventory, the developer chooses a version policy. Anthropic updates its managed skills automatically, and `"latest"` is the recommended value for them. For production stability, the advice changes to pinning specific versions. Custom skills, which users define for their own workflows, are versioned with epoch timestamps.